**I'm new to Rising Academies. Who are they, and how big is their operation?**

Rising Academies is an education organization founded in Sierra Leone in 2014. Its aim is to improve learning outcomes in the places that need it most, and it pursues that with a blend of high-tech and low-tech learning solutions. When Anthropic published its case study on the organization, Rising Academies was working with 1,000 schools across Africa and supporting more than 300,000 students through its programs. It also developed two mobile tools using Claude: the student math tutor Rori and the teacher support system Tari.